Back from a week away, a product designer learns that she missed the discussion of next year's plans. She would like the recap and any documents attached to that call.

The zoom-mcp skill in the partner-built Zoom plugin of Anthropic's knowledge-work-plugins repository calls the fitting approach "Search Then Inspect Assets". It describes this as the main MCP pattern for retrieving summaries, recording references, linked docs and other meeting-related assets. Two Zoom MCP tools are called in order:

```text
Step 1:
search_meetings
  q: "product roadmap"
  from: "2026-03-01"
  to: "2026-03-06"

Step 2:
get_meeting_assets
  meetingId: "MEETING_ID_OR_UUID"
```

The search comes first because the designer knows only the topic and the dates. Once the meeting is found, `get_meeting_assets` is called with `meetingId` set to that meeting's ID or its UUID, since the parameter takes either identifier.